**Why does a text-extraction event say `not_applicable` for Purview labels? Does that mean the file has no label?**

It doesn't tell you that. In the Compliance API activity feed (`GET /v1/compliance/activities`), a `claude_file_text_extracted` activity carries a `purview_sensitivity_labels` field that describes the Microsoft Purview sensitivity labels on a file a user added. The `type` value `"not_applicable"` means labels are not read from files of that type at all. The value appears whether or not such a file could hold a label, so a `"not_applicable"` result is a statement about the file type, and you can't treat it as evidence that the file is unlabeled. A completed label read is reported with `type` `"found"` instead.